**A pause before processing, controlled by a server you pick**

A checked prompt or tool call can wait, unprocessed by Claude, until an external service answers allow or deny. That service is called the AI security server, the organization chooses it, and the mechanism that sends it content is Inference hooks, a feature limited to Claude Enterprise. Prompts and tool calls make up the default set. Extending the checks to uploaded files, along with their MIP labels (Microsoft Purview sensitivity labels), is a beta capability.